**Get Skill on Claude Platform on AWS**

Get Skill, the beta endpoint that retrieves one skill by ID, is reached on Claude Platform on AWS at a host that includes the AWS region:

```bash
curl https://aws-external-anthropic.$AWS_REGION.api.aws/v1/skills/$SKILL_ID \
    -H 'anthropic-version: 2026-10-21' \
    --aws-sigv4 "aws:amz:$AWS_REGION:aws-external-anthropic" \
    --user "$AWS_ACCESS_KEY_ID:$AWS_SECRET_ACCESS_KEY" \
    -H "x-amz-security-token: $AWS_SESSION_TOKEN" \
    -H "anthropic-workspace-id: $ANTHROPIC_AWS_WORKSPACE_ID"
```

The `--aws-sigv4` option signs the request with SigV4, and `--user` supplies the AWS access key ID and secret access key. The session token goes in `x-amz-security-token`, and the workspace ID goes in `anthropic-workspace-id`.